**Q: New to the Model Context Protocol and confused: do I build a server or a client?**

It depends on which side of the connection you're on. In MCP (Model Context Protocol), you build an **MCP server** to expose your data and tools. You build an **MCP client** when you are developing an application that connects to MCP servers. If you have a database or a tool that AI applications should be able to reach, write a server. If you're creating the application that needs to reach those data sources and tools, develop a client. Servers offer data and tools, and clients connect to the servers.